# Troubleshooting: "block is bound to a different conversation" after shortening history

**Symptom.** A Claude Messages API request to a model with preserved thinking, such as Claude Fable 5.1, returns a 400 error saying a block is bound to a different conversation. The request sets `thinking.block_binding.prefix_mismatch_behavior` to `"error"` (beta header `thinking-binding-controls-2026-08-01`).

**Meaning.** A thinking block failed the prefix check, which tests sent-back thinking against the conversation that produced it. Look at the start of the error message: it gives the path of the first failing block.

**Causes to look for in how history was shortened.**

- Your code wrote a summary and kept later turns behind it.
- Claude produced the turns while your code summarized in the background.
- The history was cut, and the turns after the cut were kept.
- You kept turns by pausing after compaction at a token threshold.

Not using on-demand compaction does not rule these out. They apply wherever the prefix check runs.

**Fixes.** Delete the `thinking` and `redacted_thinking` blocks in the affected turns and preserve their remaining blocks. Alternatively, switch to `"drop_block"`:

```python
thinking = {
    "type": "adaptive",
    "block_binding": {"prefix_mismatch_behavior": "drop_block"},
}
```

Send that setting on every request that still includes the affected turns, not just the next one. Requests then succeed, and each dropped block shows up in the response's `input_transformations` with `reason: "prefix_binding_mismatch"`.

**Side effect.** With either fix, Claude sees those turns without their thinking, and output token counts can rise.